**Troubleshooting: default model problems in Claude Code on Amazon Bedrock**

**Amazon Bedrock rejects requests to Claude Opus 5.6.**
Check the account's data retention setting. Bedrock rejects Opus 5.6 requests when retention is turned off and the account isn't confirmed for zero data retention. To run the model with retention, turn on the `aws_review` mode in each AWS Region you use, knowing that AWS can review your prompts and responses in that mode. In AWS GovCloud (US), consult the separate guidance on who can use the model there instead. An account that turned retention on earlier, for example for Claude Fable, has its prompts and responses retained once Claude Code begins using Opus 5.6.

**A startup notice appears and the session runs on an earlier model.**
You haven't pinned a model, and the default isn't available in your account. Claude Code picks an earlier version for that session, or a Sonnet model when no Opus version is available. Enable the model named in the notice, or pin a version of it with the matching `ANTHROPIC_DEFAULT_*_MODEL` variable, and the notice stops.

**Requests fail on the default model, and nothing is pinned.**
The account may have no quota for the default model. Failures can continue until you raise the quota or pin a model version.

**You see `<model> would run outside your AWS region`.**
This message applies to the Invoke API and means that the session is using an older version. Claude Code can hold an older version under a regional prefix. With an EU or Asia Pacific prefix, Opus 5.5 and Sonnet 4.5 each remain the default until your account lists the 5.6 version under a regional prefix.